**What `the client is not registered for this grant` means**

`the client is not registered for this grant` is the `error_description` that accompanies `unauthorized_client` when a linked billing app has no operator service account. It comes from the code exchange in Claude Platform OAuth (beta), and choosing an operator service account in the Claude Console fixes it. Two other setup gaps cause the same error, and for each of them `error_description` names the workspace problem. The app may lack a default workspace that isn't archived, or the operator service account may not be a member of that workspace. The built-in workspace named **Default** is an example of one to choose.